**Q: I maintain a Claude Code plugin, and every time I edit a skill's description I try prompts by hand to see if it fires. Can I get an actual measurement?**

You can, provided that the skill ships in a plugin. Write an eval case that uses a `tool_used: Skill` grader, a grader being the check that scores a run. Then run the case with:

```bash
claude plugin eval
```

That tells you how often the skill triggers over a set of realistic prompts, which replaces trying them one by one. Repeat the run after each change to the description so that you can see how the edit affected triggering.